Tomasz maintains an older integration that registers customers with the Claude API. He wants to start passing along what his platform knows about each customer, such as their country and account state, but his client still sends an old beta header.

Those details belong in `external_user_details`, an optional object on the beta Create User Profile endpoint (`POST /v1/user_profiles`). It holds details about the entity as the platform states them. Its fields are `account_status`, `country`, `email_hash`, `entity_type`, `name_hash`, `onboarded_at` and `reference_id`, and every one is optional.

The object is not accepted under the legacy `user-profiles-2026-03-24` and `user-profiles-2026-08-18` beta headers. Those versions take a top-level `external_id` instead, and `user-profiles-2026-08-18` also takes `external_user_onboarded_at`. As long as Tomasz's client sends either legacy header, he cannot use `external_user_details`.